**Q: Claude Enterprise: what's the click path to set a plugin's availability for one group? I see "Default access" but I'm not sure that's it.**

**Default access** is the availability for the whole organization. For a group, use **Group access…** in the same menu:

1. In **Organization settings**, go to the **Inventory** tab of **Plugins & skills**, or to the **Plugins** page.
2. Open the menu at the end of the plugin's row.
3. Select **Group access…**.
4. Choose a group and the availability for it.

You need to be an Owner or Primary Owner, or hold a custom role with **Libraries** set to **Can manage** and **Identity & Access** set to **Can view**.